**`estimated_overage_spend`, `attributed_list_price` and `currency`.** The first two are the monetary fields of the Claude API's beta Get Skill Usage endpoint (`GET /v1/organizations/analytics/skills`). Both are decimal strings in the minor unit of `currency`, which for USD is cents, so "1250" is $12.50. Fractional cents are possible in `estimated_overage_spend`. The `currency` field holds an uppercase ISO-4217 code: always "USD" when either amount is populated, and null whenever both amounts are null. The endpoint is for Claude Enterprise organizations using a key with the `read:analytics` scope.